Adding a refusal rescue to existing TypeScript code for Claude Fable 5.2 takes three edits, because the Claude API offers server-side refusal fallback as a beta. First, change the call from `client.messages.create` to `client.beta.messages.create`. Second, enable the beta through `betas`. Third, name the backup model in `fallbacks`.

```typescript
const response = await client.beta.messages.create({
  model: "claude-fable-5-2",
  max_tokens: 16000,
  betas: ["server-side-fallback-2026-07-01"],
  fallbacks: [{ model: "claude-opus-4-8" }],
  messages: [{ role: "user", content: "Draft a changelog entry." }],
});
```

These edits don't apply to Batches API requests or to Amazon Bedrock, Vertex AI and Microsoft Foundry, and the docs omit the parameter for Claude Platform on AWS.